**Our Salesforce stages are always behind reality. How does Anthropic's business development team keep theirs current with Claude, and can it change records without asking?**

The team uses what John Albert's August 2026 article calls the pipeline scanner skill. It reads Anthropic's internal guidance on opportunity stages and compares that with what is actually happening in Gmail and Gong. Albert's example is a customer the team has met with who has moved on to pricing questions, which suggests the opportunity should probably advance a stage. The skill does not apply changes by itself. Claude proposes each Salesforce update along with the evidence behind it and waits for the rep's approval. When Albert edits or rejects a proposal, the skill records the reason so the same mistake isn't repeated.